An expired OAuth access token in a Claude Managed Agents vault (the beta store for per-user credentials) is refreshed as part of periodic credential re-resolution. This applies to credentials of type `mcp_oauth`. The refresh can fail: the refresh token may be invalid, or the OAuth server may answer with an irrecoverable error. To learn when that happens, subscribe to the webhook event emitted for it, `vault_credential.refresh_failed`.